# Decision guide: keep an MCP tool rule, or bring the server to the Office add-in?

A tool rule in the Enterprise Admin Console sets how one MCP tool is treated, for example "allow" or "blocked". Claude Desktop and Claude for Microsoft 365 (the add-in for Excel, PowerPoint, Word, and Outlook) use the same rules, but the add-in can't apply them. It drops any server that has a rule, even one set to "allow".

**Does a tool need to stay blocked?** Keep the rule and accept that the server stays out of the add-in. If you delete the rule to restore the server, the tool that was "blocked" becomes able to run in both Claude Desktop and the add-in.

**Is member approval enough of a check?** Then the rule can go. Without one, the member's approval is the only check that the add-in places on a tool. It asks before each call until the member selects the server's "Always allow" button, such as "Always allow FactSet tools". That choice covers all of the server's tools, not only the one being called.

**If you keep a rule, who should lose the server in the add-in?** The location of the rule decides:

| Where the rule is set | Who loses the server in the add-in |
| - | - |
| The server's "Tool policy" | All members; a group's permission policy can't clear the rule |
| A group's permission policy | Every member of that group, even if another of their groups selects the server without a rule |

For example, someone in both a Sales group whose policy has a rule and an Analysts group whose policy selects the server with no rule still doesn't get it in the add-in.